**Code review: hand-rolled compaction in Python for a Claude API agent**

Compaction shrinks an agent's context by swapping its conversation for a summary. The change under review adopts `demo_compact`, the roughly 25-line sample from the Claude Cookbook (March 20, 2026):

```python
import json

def demo_compact(client, messages: list[dict], model: str) -> list[dict]:
    lines: list[str] = []
    for msg in messages:
        role = msg["role"]
        content = msg.get("content", "")
        if isinstance(content, str):
            lines.append(f"[{role}] {content}")
        elif isinstance(content, list):
            for block in content:
                bt = block.get("type", "?")
                if bt == "text":
                    lines.append(f"[{role}] {block['text']}")
                elif bt == "tool_use":
                    lines.append(f"[{role}→tool] {block['name']}({block.get('input', {})})")
                elif bt == "tool_result":
                    body = block.get("content", "")
                    body = body if isinstance(body, str) else json.dumps(body)
                    lines.append(f"[tool_result] {body[:200]}{'…' if len(body) > 200 else ''}")
    transcript = "\n".join(lines)
    resp = client.messages.create(
        model=model,
        max_tokens=1024,
        messages=[{
            "role": "user",
            "content": (
                "Summarize the following agent transcript, preserving key "
                "decisions, facts learned, and open threads. Be concise.\n\n"
                f"<transcript>\n{transcript}\n</transcript>"
            ),
        }],
    )
    summary = resp.content[0].text
    return [{"role": "user", "content": f"[conversation summary]\n{summary}"}]
```

**Mechanism.** All three steps are present. The loop renders the conversation to text, the API call asks the model to summarize it, and the return value is a fresh message list holding only the summary.

**Scope and cost.** Compaction covers every kind of context growth, including the agent's reasoning text, the user back-and-forth and session decisions as well as tool results. Each use costs inference, visible here as the extra `client.messages.create` call that runs the summarizer.

**Information loss.** Callers can expect goals, key decisions, facts and major discoveries to survive. The specific sequence of actions and the exact wording of earlier turns will not, and specific numbers may be dropped. The prompt string determines what is retained, so it deserves the closest review.

**Requested change.** This function is a minimal illustration with no trigger of its own. Anthropic's first-party API version is robust and tested, and it supplies automatic triggering at a token threshold, a typed content block that fits natively into the conversation, and correct tool-use pairing. Prefer it for the shipped agent.